**If I hit sign out in the Claude add-in for Excel, is my login actually killed on Anthropic's side, or just forgotten locally?**

Signing out of Claude for M365 sends Anthropic a request to revoke the Claude account sign-in held by that task pane, so it can no longer be used to obtain new access tokens. This covers sign-ins to an organization that manages the add-in from the Enterprise Admin Console as well.

There are two limits. The add-in makes the revocation request a single time, and if it fails there is no retry. And if another Office app has its own storage and its own separate Claude sign-in, that one is not revoked. On macOS, where each Office app has its own storage, signing out in Excel leaves a separate Word sign-in untouched until you sign out there too.